Partway through handling a client request, a Model Context Protocol (MCP) server may need text from a language model. Under protocol version `2026-07-28` it sends an `InputRequiredResult`, and the model's output later comes back in `inputResponses` when the client retries the request. The item that the server places in the result's `inputRequests` is a `sampling/createMessage` request, part of the Sampling feature that this version deprecates.